**Q: Artifact invite landed in my other inbox. How do I accept it from my usual Claude account?**

Sign in to the Claude account you normally use, and open the invite while you are signed in. That is the step Claude's December 10, 2026 changelog entry gives for accepting an invite to an artifact when it was sent to an email address you don't use with Claude. You don't need a separate Claude account under the address that received the invite. The method works when the artifact's owner has a Pro, Max, or Ultra plan, and any company domain restrictions continue to apply to the invite.